**Making duplicate MCP events recognizable**

One upstream event can reach a client twice, say through a webhook emit and again through a poll backfill. The client can drop the repeat when both copies share an identifier. The Model Context Protocol (MCP) Events extension (SEP-3415, Final, created 2026-10-05) therefore recommends, at SHOULD level, that servers pass along the upstream system's own stable ID where one is provided: a Gmail message ID, a Kafka offset, a GitHub delivery GUID or a Stripe `evt_*`. Generation by the server SDK happens only when the author provides nothing. The server-assigned field holding this value is `eventId`.